**Anatomy of `tool_search_tool_result`**

`tool_search_tool_result` delivers the outcome of a search by the Claude API's built-in tool search tool (Claude 4.5 and later models):

```json
{
  "type": "tool_search_tool_result",
  "tool_use_id": "srvtoolu_01ABC123",
  "content": {
    "type": "tool_search_tool_search_result",
    "tool_references": [{ "type": "tool_reference", "tool_name": "get_weather" }]
  }
}
```

`tool_use_id` matches the ID of Claude's search call. `content` is a nested `tool_search_tool_search_result` object, and its `tool_references` array points to the discovered tools. The block belongs in the message history exactly as it was received.